# Decision Guide: Which Legal-Clinic Command Fits the Task?

A law clinic student using the legal-clinic plugin from Anthropic's anthropics/claude-for-legal repository can choose among these commands by asking what the moment calls for.

**If you are new to the clinic or the semester is starting,** run `/legal-clinic:ramp`, the onboarding walkthrough. The `ramp` skill is also meant to respond when a new student says "onboard me", "I'm new to the clinic" or "getting started". For the one-page reference card, run `/legal-clinic:ramp --card`.

**If a case needs internal analysis,** use `/memo`. It produces a memo in IRAC format and flags the research gaps.

**If you are beginning research on an issue,** use `/research-start [issue]`. The result is a roadmap that lists statutes to check, case law areas and search terms. These are leads, not authoritative citations. The third practice exercise in the `ramp` walkthrough drills that limit with this command:

```
/research-start "habitability defense to eviction in [state]"
```

None of the roadmap's citations are verified, and that is deliberate. The student selects a single statute from it and explains how to confirm that the statute is current and applies to the matter. The skill's stated point is that `/research-start` is a starting place, not a citation, and that the research remains the student's work.

**If someone needs a case update,** use `/status [audience]`, which tailors its summary to the client, the professor or the court.

**If the task is routine correspondence,** use `/client-letter [type]`. It draws on templates for items such as appointment confirmations, document requests and status updates.